**`GET /priorities` and the tag endpoints in PagerDuty**

`GET /priorities` returns a PagerDuty account's priority levels, P1–P5. The `id` it returns is the value to use in an incident's priority reference, which has this shape:

```
"priority":{"id","type":"priority_reference"}
```

Account-wide tags are at `GET/POST /tags`. `GET /{entity_type}/{id}/tags` lists the tags on a user, team or escalation policy. The pagerduty-api skill reference in Anthropic's claude-tag-plugins repository documents these endpoints.